The nightly job that copies Claude Code metrics into a weather app company's database failed silently for six weeks. The developer who discovers this fears that the missed days are gone and the productivity chart will keep its hole.

Those days can still be requested. The Claude Code Analytics API, the Admin API report of daily Claude Code usage, retains historical data and keeps it accessible. No deletion period is specified for this data.

To backfill, the developer loops over the missing dates and sends one request per date, because `starting_at` returns a single UTC day:

```
https://api.anthropic.com/v1/organizations/usage_report/claude_code?starting_at=2025-09-08
```

Each call needs Admin API credentials, such as a Console Admin API key. When a response has `has_more` set to `true`, the job passes the `next_page` value as the `page` parameter and continues until `has_more` is `false`, then moves to the next date.